Ana has just inherited a web project from a developer who left, and her first ticket asks her to update the Zoom diagnostics library. She does not yet know which release the project runs, and she is unsure what to do first.

The partner-built Zoom plugin in Anthropic's knowledge-work-plugins repository has a safe upgrade checklist for the Zoom Probe SDK, and its opening two items give her a starting order. First, pin and record the current and target version of the `@zoom/probesdk` package. Second, compare the get-started docs, the API reference and the sample repo's behavior. The same reference lists naming drift as a compatibility risk, for example `type` vs `rendererType` for the renderer option across docs and examples. Ana writes down both version numbers, then sets the three materials side by side and notes where they differ.